**Q: I've planned trials for years, and my understanding is that any Medidata user can get site predictions through the Claude connector, mainly once a study is already enrolling. Is that correct?**

That doesn't match how Medidata's MCP Connector for Claude is described in the Claude marketplace, on either point. The site prediction tool is called Predictive Site Ranking, and the listing says it enables Intelligent Trials customers, a narrower group than Medidata users in general. The stage it names is protocol planning: those customers use the tool while planning a protocol to predict which clinical trial sites align with their enrollment goals. The connector's other tool, Platform Help, is described simply as letting users query Medidata's platform documentation about products like Rave EDC, Data Connect and Clinical Data Studio.